Auto Labels is a feature of Superhuman Mail, the email and calendar assistant for Gmail and Outlook listed as a plugin in the Claude marketplace. The listing says of it: "Separates what needs a reply from what is FYI." It is the first of three features named there for staying on top of email, ahead of Auto Drafts and Auto Archive.